**`setModel()` and unknown model ids**

`setModel()` changed how it treats unfamiliar model ids in version 0.3.268 of the TypeScript Claude Agent SDK. Given an id that the CLI doesn't know locally, it now confirms the id with the API the first time a session uses it. Before that release, such an id was refused as unrecognized.